Your agent runs on Claude Opus 5.5 or another model with preserved thinking, and its history is getting long. Trimming tool results in application code is off the table there, so you need a method that is not treated as rewriting a tool result. On the Claude API, server-side compaction qualifies, as server-side context editing does, and compaction is the one to use in place of the prune. Failures remain possible, because turns retained after the summary follow separate rules about returning or removing their thinking.